**"Connected" says nothing yet about the seating chart**

The box office of a concert hall wants staff to ask Claude which seats are on hold. A developer exposed the ticketing system as an MCP server, reached it from Claude Enterprise through an MCP tunnel, and signed in with OAuth. The connector in claude.ai shows as connected, and the manager asks whether staff can start tonight.

One check is left. Connecting the connector exercises the OAuth sign-in: the member signs in at the authorization endpoint, approves access, and sees the connected status. The server's tools are checked separately, by testing the MCP tunnel with a tool call. For the concert hall, that means having Claude call the seat-hold tool through the tunnel. With both results in hand, the developer can report on the login and on the tools.